**Mixing models across primary agent and subagents**

*Planning a multi-agent setup. The main agent's model supports mid-conversation system messages, but one subagent's model doesn't. Will my system events start failing?*

The subagent's model won't cause a rejection. In Claude Managed Agents (beta), a `system.message` event lands on the primary thread and nowhere else, so the API has no reason to inspect the models your subagents use, and it doesn't. The model check looks only at the agent's primary model. If that one lacked support, you'd get the `model_does_not_support_mid_conversation_system` validation error whatever the subagents run. Keep the flip side in mind while designing: the event isn't delivered to subagent threads, so don't count on it as a direct channel to them.